**Q: I have one specific category page in my Wix shop that I want reviewed, and I'd like to know what to test first. Which part of the WiX Stores Sales & CRO - Automations.app plugin does that?**

That is the `wix-stores-audit` skill. The plugin's Claude marketplace listing says it audits an exact Wix Stores page and ranks evidence-backed sales and signup experiments, so the output orders the experiments for you. It is meant for product, category, gallery or storefront diagnostics and for scoped review, and a category page is one of those cases. The listing attaches a condition to this use: it applies when Wix Stores has been confirmed.